**When a connector's approval prompt lacks Always allow**

You are on an Enterprise plan with a custom role, working in Claude Science (beta), and a connector's approval prompt gives you no **Always allow** option. The change has to be made for your role, so take it to an Owner of your organization. Name the connector and ask for it to be set to **Always allow** for your role. The Owner does this at claude.ai/admin-settings/roles, the page called **Organization settings > Roles**.